**Encryption key services, identity federation, Claude Tag and trace deliveries: source addresses**

Four kinds of connection that Anthropic makes to customer systems are encryption key services, identity federation, Claude Tag's connected services and OpenTelemetry trace deliveries. Each one can come from either of two outbound ranges:

```text
160.79.104.0/21
153.61.216.0/21
```

Trace deliveries have an exception. On Claude Platform on AWS, OpenTelemetry trace deliveries are sent from other addresses, and those addresses can change.